**"Archive inactive sessions" in the Claude Code VS Code extension**

"Archive inactive sessions" is a setting in the Claude Code VS Code extension that automatically archives sessions once they have been inactive for a set period. The default period is 14 days. It was added in 2.1.265 on September 8, 2026. A few days earlier, 2.1.261 (September 4, 2026) had added "Archive session" to the session list's right-click menu.